A wedding-speech writing service sends an automatic "Changed your mind?" email whenever a planner's attempt to connect a Claude organization ends with the text `the user declined the request`. Several planners reply that they never refused anything.

They may be right. In linked billing, a beta on Claude Platform, that `error_description` accompanies `access_denied` for four different causes: the person clicked **Cancel**, the approval page had no organization to offer, the app's **Who can link** setting blocks linking, or the app isn't live and the person isn't on its **Test users** list. The text can't reveal which one occurred.

After ruling out the two app-side causes, the service should send neutral wording, for example: "Linking didn't complete. Please check which Claude account you signed in with, and your role in the organization you want to link."